**Q: Our team renamed a GitHub repo last month, and now adding it to a Claude Tag Bundle by its old name fails. Shouldn't the old name still resolve?**

It isn't accepted for new entries. The Claude API's beta Update Bundle Repositories endpoint answers 400 `repository_renamed` when an entry you add is a former name of a repository available to your organization, so add it under its current name.

The broader rule is that any entry not already in the list has to be available to the organization. If an added entry matches nothing available, the response is 400 `repository_not_available`. Both checks concern added entries.